Claude Opus 5.6 is the default model in Claude Code on most plans, and it is a Covered Model. It requires data retention unless two conditions are met: Anthropic confirms that the organization is eligible to use it under Zero Data Retention (ZDR) for its own internal use, and the organization accepts any required terms. The Anthropic account team is the contact for checking eligibility.